**Debugging through an HTTP proxy, I see six `anthropic-priority-` headers on some Claude responses and none on others. What triggers them?**

They appear when a request uses `service_tier="auto"` with a model for which your organization has a Priority Tier commitment. Input and output tokens each get a limit, a remaining count and a reset time:

```text
anthropic-priority-input-tokens-limit: 10000
anthropic-priority-input-tokens-remaining: 9618
anthropic-priority-input-tokens-reset: 2025-01-12T23:11:59Z
anthropic-priority-output-tokens-limit: 10000
anthropic-priority-output-tokens-remaining: 6000
anthropic-priority-output-tokens-reset: 2025-01-12T23:12:21Z
```

Seeing them tells you the Claude API request was eligible for Priority Tier, even if it was over the limit. For the tier actually assigned, read `usage.service_tier` in the response body. Service tiers are legacy, and new Priority Tier commitments can't be purchased.